**Q: My guess is that Anthropic built the Claude Platform Compliance API mainly with regulated industries in mind. Am I reading that right?**

That matches the reason Anthropic gave when it announced the API on March 30, 2026. It pointed to organizations in regulated industries, naming financial services, healthcare and legal as examples, and said they need detailed records of who accessed what, when, and what changed. Anthropic's argument is that without programmatic access to that data, compliance teams have to rely on manual exports and periodic reviews, and those methods don't scale. The Compliance API addresses this by letting admins retrieve audit logs programmatically.